At quarter's end, an agency account manager named Lucas owes a client's managing director a summary of LinkedIn advertising. The director dislikes jargon. She wants to know whether targets were met, how things compare with last quarter, and why.

Lucas can use `linkedin-results-recap`, one of six skills in LinkedIn Ads Skills by PaidSync.ai in the Claude marketplace. It writes a plain-words recap of LinkedIn ads results for a period. Spend, leads and website conversions are each set against target and against the period before, which handles the director's first two questions. For her third, the recap says what moved those figures and which campaigns, ads and audiences did it.

The plugin's skills work from Campaign Manager exports or live through the bundled PaidSync connector, so an export for the quarter is one way for Lucas to begin.